**Two decisions to make before extracting a release**

Location and permissions both come before extraction when self-hosted Claude Managed Agents is upgraded on Docker Compose. The new stack runs out of the directory that holds the archive, so choose one that will stay in place. Next, look at the shell's umask, because a value more restrictive than `022` produces a stack that fails to start. In that case the fix, applied prior to unpacking, is the command `umask 022`.